**What happens to a marketplace checkout after the background check**

Claude Code's unattended check for new commits in a plugin marketplace leads to one of two actions. With nothing new on the remote, the local checkout is not touched. New commits, an unreachable remote or an authentication failure all lead by default to a fresh clone that takes the old checkout's place. The old checkout survives if the fresh clone doesn't succeed, which can happen when a large repository causes a timeout. This sequence is part of background auto-update.